**Q: Our Claude Approvals policy lives on the default branch, so I assumed pull requests into our release branches are left alone. True?**

Not once it's enforced. An enforced Claude Approvals policy (`.claude/approvals.yml` with `mode: enforce` or no `mode` line) also covers GitHub pull requests into branches other than the default branch. Before switching out of observe mode, list each branch whose merges the **Claude Approvals** check should gate, so that you can require the check there as well as on the default branch.

Consider one side effect before you require it on a release branch. On non-default branches, a pull request that changes no file covered by the policy gets no check at all, so a required **Claude Approvals** check waits.